**"Package validation failed" when publishing to the MCP Registry**

"Package validation failed" is an error that can stop a GitHub Actions workflow from publishing an MCP server to the MCP Registry, which is in preview. It calls for two checks on the server's underlying package. First, verify that the package was successfully published to its package registry, such as npm or PyPI. Second, confirm that the package has the necessary verification information. In the example workflow for an npm-based server, the relevant earlier step is `npm publish`, which runs before `./mcp-publisher publish` sends the server to the MCP Registry.